A Python developer's event-ticket monitoring agent feels slow, and print statements scattered through the driver don't show which browser call takes the time. They also want page text filtered before Claude reads it.

The browser toolset in the Anthropic Python SDK (beta) allows both in one subclass that overrides `execute`. `MyBrowser`, `log`, and `redact` are your own:

```python
import time


class TracedBrowser(MyBrowser):
    def execute(self, context, name, input):
        started = time.monotonic()
        result = super().execute(context, name, input)
        elapsed_ms = (time.monotonic() - started) * 1000
        call_id = context.tool_use.id if context.tool_use else "-"
        log.info("%s %s %.0fms", call_id, name, elapsed_ms)
        return redact(result) if name == "get_page_text" else result
```

The call ID comes from `context.tool_use.id`, with `"-"` as a fallback. Testing `name` limits the filter to `get_page_text`. The override makes Claude get offered all default-on members (tools), so disable those the driver can't serve through `configs`.